**Every message fails the same way on an older install**

Devon, a freelance web developer, hasn't updated his tools in a while. Now each message he sends in a long Claude Code session comes back with ``API Error: 400 ... Invalid `data` in `redacted_thinking` block``, and rephrasing the prompt makes no difference.

Rewording can't help, because the problem sits in an earlier turn: the conversation history carries a `redacted_thinking` block that the API refuses. Before v2.1.282, Claude Code kept that refused block in the conversation, so every later turn failed with the same error. Newer versions leave the earlier thinking out of the request and retry once.

If Devon is on v2.1.281 or earlier, he updates and then resumes the same session:

```bash
claude update
```

Should the error persist after that, he runs `/clear` to begin a conversation that doesn't carry the block.